GitHub Enterprise Server (GHES) setup for Claude Tag uses a GitHub App that you create on your own instance. You don't install Anthropic's Claude GitHub App there. Claude Code shares this setup, and the Claude Code GitHub Enterprise Server guide explains how to create the app and register it. The GHES instance has to be reachable from the public internet for the connection to be possible.